Every chart carries a source citation, and every chart must be traceable to the model or valuation data behind it. The first rule is a formatting check; the second, that charts be "accurate and auditable to source data," is one of the listed success criteria. Other formatting checks cover uniform styling, sequential figure numbering, and clear titles and captions. These requirements govern Task 4 (Chart Generation) of the initiating-coverage skill in Anthropic's `anthropics/financial-services` repository.